# Acceptance test plan for a Claude Enterprise IP allowlist

This plan verifies the IP allowlist (beta) of a Claude Enterprise organization, which confines covered apps to listed IP ranges. "Unlisted" means any network whose address is absent from the list.

| Test | Expected result |
|---|---|
| Member opens Claude on the web or a desktop app from home Wi-Fi | Page titled "Your current network can't access this organization" |
| Member uses a mobile app on mobile data, or a laptop off the VPN | Blocked until connected through a listed network |
| Member tries Cowork, Remote Tools, Claude in Chrome, or an Office add-in from an unlisted network | No access to the organization |
| Member runs Claude Code signed in with a Claude account, unlisted | Blocked |
| Member tries a connector or an artifact in a covered app, unlisted | Blocked, unless a user shared the artifact outside the organization |
| Member uses Claude Design, Claude in Slack, or Claude Academy, unlisted | Not restricted by the allowlist |
| Owner connects unlisted, with no way back in enabled | Blocked like other members |
| Owner connects unlisted, with the optional way back in enabled | Allowlist settings only |
| Script calls the Admin API or Compliance API, unlisted, with a key that covers only this organization | Rejected |

**Proxy test.** From the office network, exercise Claude in Chrome, Cowork, Remote Tools, and work across apps in the Office add-ins. All four depend on `bridge.claudeusercontent.com`. If they fail while other apps work, check whether the proxy uses a different outbound address for that host than for `claude.ai` and `api.anthropic.com`, and list that address too.